**Help desk reply: which key and which calls for group cleanup**

Hi Daniel,

You asked how to rename one group and delete another by script, and whether your Claude Console admin key would do. It won't. The Admin API's group endpoints, `/v1/organizations/rbac_groups` and the `/members` paths below it, are offered only to Claude Enterprise (claude.ai) organizations. Ask for an Enterprise Admin API key with `read:rbac_groups` to look groups up and `write:rbac_groups` to change them.

Both of your tasks use one path, `/v1/organizations/rbac_groups/{rbac_group_id}`, where `GET` reads, `POST` renames and `DELETE` deletes. Begin with the read, shown here in the Anthropic Python SDK:

```python
client = anthropic.Anthropic()

group = client.beta.organization.rbac_groups.retrieve(
    "rbac_group_01UvWxYzAbCdEfGhIjKlMn"
)
print(f"source_type: {group.source_type}")
```

Should it print `scim`, the group came from our identity provider. The read is all you get, and a rename or delete returns 400. If it prints `direct`, the group was created in claude.ai or by API, and you can continue.

To rename:

```python
client.beta.organization.rbac_groups.update(group.id, name="Platform Engineering")
```

Nothing besides `name` can be edited with that call.

To delete, retrieve the other group the same way and run:

```python
deleted_group = client.beta.organization.rbac_groups.delete(group.id)
```

The confirmation has two fields, the group's `id` and `type: "rbac_group_deleted"`. Please warn the team lead before you run it. The members remain in their organizations, but the permissions from that group's roles go away for them, and a group spend limit, if the group had one, stops applying.

Regards,
IT Operations